**Can I force a tool call when async tools are on?**

I set `tool_choice` to `any` on the Claude Messages API so that Claude would have to do something, and it called `wait`. Is that a bug, or is forcing unsupported here?

**Answer:** It's expected behavior. Forced tool use works with async tools wherever the model and your thinking setting permit forcing in the first place. The wait tool, which you declare in `tools` so Claude can pause until a slow call's result arrives, is treated as one of the request's tools. A `tool_choice` of `any` may therefore select it. A `tool_choice` of `tool` can also name it, if a wait call is what you want to force. To force a different specific tool, name that one instead.